The ingest role, `anthropic-efs-${RoleDigest}-ingest` (RoleDigest is the stack's 20-character role-name value), is how Anthropic writes retained data to a customer-held Enterprise Frontier Safeguards (EFS) S3 bucket. The CloudFormation template lets it act under `slab/`, `media/`, `safeguards-data/slab/` and `safeguards-data/media/` with the three actions below. It also holds `kms:GenerateDataKey` and `kms:Decrypt` on the bucket's KMS key. Nothing in its policy allows getting or deleting objects.

```yaml
- Sid: WriteSlabAndMedia
  Effect: Allow
  Action: ["s3:PutObject", "s3:AbortMultipartUpload", "s3:ListMultipartUploadParts"]
```